# Who uses Warp? Questions and answers

**What is Warp?**
Warp is a software startup in North America that uses the Claude Platform. Its product is an agentic development environment, a workbench where agents are run, managed and scaled, and it is grounded in an open-source terminal that has over 60k GitHub stars.

**How large is the user base?**
Anthropic's case study of Warp put it at 800K monthly developers. It also reported users at 56% of the Fortune 500 and cited engineering teams like Ramp, Peloton and Docker.

**How much of the activity involves Claude?**
By the case study's count, Warp Agent, the company's own agent, had logged 40 million conversations in total, and 65% of those tokens went to Claude models. Warp's platform was processing 55 billion Claude tokens per day.

**Are all the users developers?**
No. The case study described an audience that no one expected: marketers and analysts. They use the terminal as a way into internal CLIs and data tools they otherwise couldn't reach, and an agent handles the parts they don't know.

**What does that look like in practice?**
Olivia Johnston, Senior Product Marketer at Warp, used Warp's agent with Claude to query internal data directly. Answers came in minutes, where previously she would have filed a request and waited on the data team's queue. "It can create dashboards and charts for me, then push them up onto our dashboard system so I can share them with everyone else," she said.